Which organization can be linked when trying out a Linked billing app on Claude Platform during its beta? Any choice must be one where the person linking has the Admin or Billing role. The app's own owning organization is a permitted choice for as long as the app isn't live. These rules govern the app's test users, the people named on its **Test users** list.